An owner looking at a tag key in claude.ai sees either **Any value** or **Predefined values only**. The first lets a project use any valid value that isn't archived, and the second limits projects to the values on the tag key's own list. In the Admin API for Claude Enterprise project tags (beta), **Any value** corresponds to `true` and **Predefined values only** to `false` in the tag key field `allow_any_value`.